**Decision guide: adjusting Claude's thinking without losing the prompt cache**

Prompt caching on the Claude API reuses prompt content between requests: the tools, the system prompt and the messages. The thinking settings and the effort level belong to the prompt too, so altering them alters what's cached. The cost depends on the change.

**To change how thinking is displayed,** edit `display` freely. Tools, system prompt and messages all stay cached. Setting a value explicitly to its default is equally safe.

**To steer the next reply,** add guidance to the latest user message or append per-message effort. Both leave the entire cache intact.

**To change top-level effort,** check the model first. On Claude Opus 5, Claude Sonnet 5, Claude Fable 5, Claude Mythos 5 and earlier models, the tools, the system prompt and the messages can all miss. On other models, tools and system prompt remain cached, and only the messages can miss.

**To change `thinking.type` or `budget_tokens`,** expect a miss on the messages. Whether tools and system prompt also miss depends on the model.

**To clear thinking blocks, switch models or edit history,** look at where the affected blocks sit. Thinking blocks carry Claude's earlier reasoning, and a model switch or a history edit can cause one to be dropped under the preserved thinking rules. When a block is dropped or cleared, that removal leaves the tools and system prompt cached, while the messages miss from that block onward.

For planning, assume that any change to the thinking type, the budget or the top-level effort invalidates the whole cache.